**I'm new to this. Before I fold a subagent into the main agent with Anthropic's single-agent-loop-kit, what should I be writing down about its prompt?**

The kit's `skill/templates/PLAN.md` template has a section called Prompt notes for exactly this. It records what the fold step will need from each prompt, the fold step being the stage where a subagent becomes a skill and tools inside the main agent. Four things are called out. First come hard limits that belong in tools. Next is persona to drop. The third item is instructions about other agents, and the fourth is router rules that conflict. The section is a plain bullet list, so you add a line for each item you find.